**Why is `models` null on some of my org's Claude API rate-limit entries? And my friend's organization shows a different model list than mine. Bug?**

Both behaviors are expected from the beta endpoint `GET /v1/organizations/rate_limits`. The `models` field names the models an entry's limits apply to, aliases included, and it is `null` whenever `group.type` is something other than `"model_group"`. An entry for the Message Batches API or the web search tool therefore has `null` there. As for the mismatch with your friend, the list covers only models that the organization has access to, so two organizations can see different names. Avoid hardcoding a list copied from another organization.